**Words flowing in the terminal**

Ingrid writes radio scripts and keeps a small Python tool that brainstorms segment intros with Claude. She wants the words to flow across her terminal as they are generated, using as little code as possible.

The Claude Python SDK has a simplified text streaming interface for this. Streaming means receiving the response in chunks while Claude generates it. The call is `client.messages.stream`, used as a context manager (a `with` block), and its `text_stream` yields the text chunks:

```python
with client.messages.stream(
    model=model,
    max_tokens=1000,
    messages=messages
) as stream:
    for text in stream.text_stream:
        print(text, end="")
```

Here `client` is the SDK client, `model` holds the model name and `messages` holds her prompt. Passing `end=""` stops `print` from adding a line break after each chunk, so the pieces join into continuous text.